**Q: Once an outside workload exchanges its OIDC identity through an Anthropic federation rule, who is it acting as? Where do I set that in Terraform?**

You set it in the required `target` argument of `anthropic_federation_rule`, part of the Anthropic Terraform provider (public beta). The target is the identity that tokens minted via the rule act as. Currently it is always a `service_account` target, identified by the service account's tagged ID, which starts with `svac_`:

```terraform
target = {
  service_account = { service_account_id = "svac_01SDCCSbTxrXDpWc1phhtcfK" }
}
```

The ID shown is a placeholder, so substitute your own. The nested `service_account` block also exposes a read-only `service_account_name`, the display name at read time, which is ignored on writes.